**Enabled EFS through the Admin API, no approved user profile**

*Turned on Enterprise Frontier Safeguards via the Admin API. Never saw an end-user question. App has no approved profile. Next step?*

Create an `application` user profile yourself and request Enterprise Frontier Safeguards (EFS) approval for it. That is the step on Claude Platform's whole-application path when your application has no approved user profile and you turned on EFS with the Admin API. The same applies if you worked in the Claude Console and it didn't ask about your end users. Send the approval request to your Anthropic account team, or to the Anthropic sales team if you have no account team.